**Does the SDK drop `speed` when it switches models?**

*My understanding was that the Claude SDK adapts the request to whichever backup model it picks after a refusal. So if the backup has no fast mode, it just runs at normal speed, right?*

No. Client-side fallback, the beta SDK middleware that retries refused Messages API requests on the models you list, sends your original request to the next model. If that request turned on fast mode with `speed: "fast"`, the retry carries the same setting. When the fallback model lacks fast mode, the retry can fail instead of returning an answer. The fix is to remove the `speed: "fast"` setting, so check this for any fallback model in your list that doesn't have fast mode.